**Q:** New analyst here. A colleague told me blue numbers in a model template are the ones I'm allowed to type over. Is that right?

**A:** Yes, under the common convention. Anthropic's 3-statement-model skill, in the model-builder plugin of the anthropics/financial-services repository, says templates use visual cues such as font color or cell shading to separate input cells from formula cells. The common color scheme it gives is blue font for inputs, black font for formulas, and green font for links to other sheets. The skill calls these common conventions and tells Claude to look for the cues in the template itself before entering data, since only input cells should be edited.